Direct calls to Notion's HTTP API are how Claude reaches a Notion workspace from a Claude Tag channel. Two similar-sounding things should not be confused with this route: an MCP (Model Context Protocol) server, and a member's personal claude.ai connector. The component making those HTTP API calls is neither of them. It is the Claude Tag Notion connector, added on the Claude's connectors tab.